# Reference card: matching Claude beta values to features

A beta value is the dated string a request sends to enable a beta feature. "All five platforms" below means the Claude API, Claude Platform on AWS, Amazon Bedrock, Google Cloud Vertex AI and Microsoft Foundry.

**`mid-conversation-tool-changes-2026-07-01`** enables mid-conversation tool changes by reference. The feature is in beta on all five platforms, though not through Bedrock's InvokeModel API according to Anthropic's docs. It follows the model list for mid-conversation system messages, which excludes Claude Sonnet 5.

**`inline-tools-2026-09-15`** permits tool changes by value or by reference on the Claude API, Claude Platform on AWS, Claude Models on Google Cloud (Anthropic managed) and Foundry.

**`mid-conversation-system-clear-at-2026-08-21`** turns on turn-scoped (`clear_at`) system messages on all five platforms, again without Claude Sonnet 5. Pass the value as a beta on Bedrock and Vertex AI.

**`thinking-display-updates-2026-08-18`** makes `thinking.display: "updates"` valid on all five platforms, passed in each platform's own way. The models are Claude Fable 5.2, Mythos 5.2, Fable 5.1, Mythos 5.1, Fable 5, Opus 5.6, Opus 5.5, Sonnet 5.6 and Sonnet 5.5 (with adaptive thinking). Omit it and `"updates"` is rejected as an unknown `display` value.

**`server-side-fallback-2026-07-01`** covers both forms of server-side `fallbacks` on the Claude API, `"default"` and the array. The older **`server-side-fallback-2026-06-01`** covers the array form only. Bedrock, Vertex AI and Foundry lack the feature; on Claude Platform on AWS it is unconfirmed, so use the SDK middleware.

**`fast-mode-2026-02-01`** goes in Messages API requests for fast mode on Claude Opus 5, a research preview on the first-party Claude API priced at $10 / $50.

**`task-budgets-2026-03-13`** enables task budgets on every platform above except Bedrock.